**Q: With automatic import on, users still get to approve their old project instructions before Claude Desktop uses them, right?**

Not anymore. From Claude Desktop v20.12914.0 (2026-12-31), with `automatic3pImport` on in the managed setting `claudeAiImport`, project instructions copied from the computer's earlier third-party sessions were used at once, without the user's review.

The change concerns project instructions from earlier third-party sessions on that computer, and it applies when `automatic3pImport` is on. If your rollout plan assumed a review step for users, update it before you turn the option on for devices that run v20.12914.0 or later.